**Porting note: swapping a shell token step for `actions/github-script`**

Workload Identity Federation (WIF) lets a GitHub Actions job exchange a GitHub-signed OIDC token for a short-lived Anthropic access token that calls the Claude API. The step that fetches GitHub's token can be written in shell or in JavaScript, and the two versions are interchangeable. This note covers moving from the first to the second.

*Before.* The shell step relies on two environment variables that the runner exposes inside the job. `ACTIONS_ID_TOKEN_REQUEST_TOKEN` is sent as a bearer credential, and `ACTIONS_ID_TOKEN_REQUEST_URL` is called with the audience appended as a query parameter. `jq` then extracts the `value` field.

```yaml
- name: Fetch GitHub OIDC token
  run: |
    curl -sS -H "Authorization: Bearer $ACTIONS_ID_TOKEN_REQUEST_TOKEN" \
      "$ACTIONS_ID_TOKEN_REQUEST_URL&audience=https://api.anthropic.com" \
      | jq -r .value > /tmp/gha-jwt
```

*After.* The JavaScript step calls `core.getIDToken(audience)` and writes the result with Node's `fs` module.

```yaml
- name: Fetch GitHub OIDC token
  uses: actions/github-script@v8
  with:
    script: |
      const fs = require('fs');
      const token = await core.getIDToken('https://api.anthropic.com');
      fs.writeFileSync('/tmp/gha-jwt', token);
```

*What carries over.* Both steps request the audience `https://api.anthropic.com`, and both leave the JSON Web Token (JWT) at `/tmp/gha-jwt`, so later steps find the file in the same place.

*What must not be removed.* The permissions block is still required after the port. GitHub hands out identity tokens only to jobs that explicitly ask for them, whichever language the step is written in. Keep `id-token: write` declared either for the whole workflow or for the individual job:

```yaml
permissions:
  id-token: write
  contents: read
```